Between classes, an economics student works at a library computer where he can't install software. He wants Claude to explain a problem set concept, but the app he normally uses is on his laptop at home.

A web browser is enough to reach Claude for Education, the version of Claude used through a university-sponsored account. He opens any browser, visits claude.ai and signs in with his university email. Browser access works on both desktop and mobile browsers, so he could take the same steps on his phone while waiting for the bus.

Claude synchronizes conversations across platforms, which means that the explanation he gets in the library will be available when he opens Claude on his laptop that evening.